Before a Thursday meeting with HR, the sole employment attorney at a restaurant chain needs to know which workers on leave have deadlines coming soon. He also wonders how often he should be checking as a routine.

The `leave-tracker` skill in the Employment Counsel plugin (`employment-legal`), from Anthropic's anthropics/claude-for-legal repository, is meant for both cases. It is intended for weekly use, and also for any moment when the attorney needs to know which leaves have upcoming deadlines of three kinds: designation, certification, or exhaustion.

So he can run `/employment-legal:leave-tracker` ahead of the meeting and also keep it as a weekly habit. Each run surfaces only the leaves that require an action and explains why. He then reviews the result himself, since the plugin's outputs are drafts for attorney review.